**Bearer tokens look easiest for Claude on `bedrock-mantle`. Should I default to them?**

*Coming from APIs where you paste a key and go, a token seems like the obvious pick. Any reason not to?*

Treat them as the last choice. Claude in Amazon Bedrock accepts three authentication paths. A Bedrock service role is the recommended one, offering the most secure long-lived access. IAM assumed roles provide identity-federated access with sessions of at most 12 hours. Bearer tokens rank last, since AWS recommends signing requests with temporary AWS credentials whenever possible and a token skips that signing. Choose according to your security requirements, and keep bearer tokens for software that has no way to sign requests.